Repeated HTTP `429` answers from the git host, or repeated exit code `75` from a wrapper installed as `git`, can lead a Claude Code self-hosted runner to skip a repository. The runner is the process that executes cloud sessions in a self-hosted environment, a Team and Enterprise public beta. Starting a new session retries the repository, and the affected session gets another attempt whenever it starts on a runner. Don't confuse this case with a refusal, logged as `could not access context source`; the line for this one is `could not read context source`.